**`continue_conversation=True`**

`continue_conversation` is an argument of `send_query`, the Python helper that the Claude Cookbook's Observability Agent notebook (September 12, 2025) imports from `observability_agent.agent`. Set to `True`, it makes the call continue the previous conversation, so a follow-up can dig deeper into what was just discussed. After a first query about the CI (continuous integration) status of facebook/react, the notebook uses it to ask about "the recent failures":

```python
result2 = await send_query(
    "Are there any flaky tests in the recent failures? You can only make one tool call.",
    continue_conversation=True,
)
```